Whether an output from Anthropic's product-legal plugin is headed "ATTORNEY WORK PRODUCT" depends on who is using it. Lawyers receive that header, while non-lawyers receive outputs framed as research and must pass attorney-review checkpoints before a launch clears. Every skill in the plugin takes its header and framing from a single answer, the role the user picks during the `cold-start-interview` skill in the anthropics/claude-for-legal GitHub repository.